**I'm new to Claude Code Projects and saw an "Environment" setting. What does it control, and do I have to choose one before anything runs?**

You don't have to choose first, because cloud threads use a default environment until you pick one in **Project settings > Environment**.

In Claude Code Projects (public beta on Pro, Max, Ultra, Team, and Enterprise plans), Claude starts a thread for each task, and every new cloud thread begins in the project's cloud environment. That environment sets four things:

- Which domains threads can reach
- Which environment variables they have
- Which network secrets are added to their requests
- What the setup script installs before Claude starts